The **⋮** menu on a row of the **Access from** table manages one credential of a Claude Tag connector, the login Claude holds for a tool it uses from Slack. Its options are **Edit**, **Rotate secret** where the credential type supports it, and **Remove credential**. The table's **Set by** column reads **Here** for a credential added directly, or names the bundle that holds the credential. A credential whose **Set by** column names a bundle has no **Remove credential** option and is removed on that bundle's page instead.